**My Claude directory submission hasn't moved and I'm worried I missed a step. Should I message Anthropic? What should I put in it?**

Look at the status first, in the developer portal at claude.ai/directory/manage. If it reads **Scanning** or **In review**, Anthropic acts next and nothing is waiting on you. Review time isn't fixed.

If you still need an answer, include three things in your message:

- the listing's name
- the organization you submitted from
- the status the portal shows

For a plugin bundle, use **Get help** or **Contact Anthropic** in the plugin's menu in the portal, or email `directory@anthropic.com`, where replies can be delayed. For an MCP connector, email `mcp-review@anthropic.com`.